Working Rust code already drives a home renovation estimator's chat, using `MessageParam` and `client.messages().create(params)`. Now the developer wants a Claude API capability that is still in beta and wonders whether the existing call can stay as it is.

In the Anthropic Rust SDK, which is itself in beta, beta API features take a separate route. The call goes through `client.beta().messages().create(params)`, and the request is built from the types in `anthropic::types::beta`. For instance, `BetaMessageParam` takes the place of `MessageParam`:

```rust
let question = BetaMessageParam::user("Hello, Claude");
let params = MessageCreateParams::builder()
    .model(Model::ClaudeOpus5_6)
    .max_tokens(1024)
    .messages([question])
    .add_beta(AnthropicBeta::ContextManagement2025_06_27)
    .build();
let message = client.beta().messages().create(params).await?;
```

The estimator's developer changes the types, inserts `beta()` into the call chain, and names the wanted beta with `add_beta()`.